An authentication vendor's callback that you registered earlier can stay on its unproven domain while Anthropic looks at your app. A new vendor callback is different: added now, it has to be on a proven domain, as does any new URI that isn't local. Even adding a `localhost` address or deleting an entry requires the homepage's domain to be proven. These are the redirect URI rules for a Sign in with Claude OAuth app (beta) that's under review.